**Q: I'm a solo practitioner and new to all this. If my legal question is too tangled for a simple search, what happens in the Clio plugin for Claude? And could it go off and do things without asking me?**

Harder questions can be handed to Vincent, Clio's legal AI agent. Vincent plans its own research, reads the sources and returns an answer with citations. According to the plugin's listing in the Claude marketplace, Claude shows you Vincent's progress along the way. On your second worry, the listing says that Claude asks you before Vincent takes any step that needs your approval. Using the plugin requires Clio Work, and the features you get depend on your plan.